The peer spreadsheet from Claude looks polished, and Hannah, a senior analyst, is tempted to forward it straight to her director. Output from a Claude for Financial Services Skill (a research preview feature with waitlist access) is a first draft, and she should check it as she would a new analyst's work.

For a result from the comps analysis Skill, the check has two parts. Hannah traces two or three of the valuation multiples back to the underlying fundamentals. She then reads the peer selection rationale against the set of peers she would have chosen herself. Adjusting the first pass is expected: swapping out a peer or setting an assumption differently is normal, because the Skill produces the draft and the judgment stays with her. If a number doesn't tie out, she points it out and asks Claude to revise.